**One refusal field for the screen, another for the code**

An app handling a Claude API refusal often needs wording to show a person and a value to switch on. Wording comes from `explanation`, which is unsuitable for parsing. The switch belongs on `category`, with a default branch for unfamiliar values. Both sit inside `stop_details`. Expect `stop_details` to be `null` when the stop reason isn't `"refusal"`, except with Resumable Messages enabled, where every response has the object and `type` mirrors `stop_reason`.